Alongside its skills, the Data Engineering plugin from the Claude plugin marketplace includes an MCP server. The server's job, as the plugin's listing puts it, is "full Airflow REST API access," meaning it connects to the REST API of Apache Airflow. It is one component of a plugin that also covers warehouse exploration and pipeline authoring.